Maria coordinates volunteers for a food bank. Every Monday she opens Google Calendar, copies the week's shifts into a list, creates matching tasks in Asana, and pastes a summary into Slack. She wants one small tool that does this from a single screen.

A Claude artifact fits the job. An artifact is something Claude builds beside the conversation, such as a dashboard or a small interactive tool, and it can connect to the apps a person has already connected to Claude. It can read from and write to tools like Asana, Google Calendar, and Slack, and it can also use any custom connectors Maria has set up.

She connects those apps to Claude, then describes the tool she wants. Connecting apps to an artifact is available on Pro, Max, Ultra, Team, and Enterprise plans, on Claude on web and desktop. The Free plan doesn't include it.